**Q: I'm new to Anthropic's Small Business plugin, and I noticed the business-pulse skill has a "Watch List" built from email. How does it decide which of my messages are worth showing me?**

It runs three searches against Gmail or Microsoft 365, all through the `search_threads` tool. Urgent threads come from this query, limited to the last 7 days:

```
is:important OR is:starred
```

Customer escalations are found by searching the last 7 days for terms like "escalation," "complaint," "cancel," "refund" and "urgent." Time-sensitive requests combine `is:unread` with keywords like "deadline," "ASAP" and "today." An unread email asking for something "today," for instance, would match that third search.